The `/claim-chart` skill of Anthropic's litigation-legal plugin allows dependent patent claims to be left out in one case: the user gave only the independent claim and said "chart the independents for now". Claude then omits those rows but surfaces the dropped claims explicitly: "Asserted dependents [X, Y, Z] not charted in this run — request: rerun with `--include-dependents` or paste the dependent claim text". The skill forbids skipping dependents silently.